The deployment directory, which holds `docker-compose.yaml`, is what carries the name of a new Claude Enterprise MCP tunnel stack install on Docker Compose, because Compose names a project after its directory. Argo CD works differently: there the name goes on the Application and on its namespace. With either tool, a name such as `mcp-tunnel-3` replaces `mcp-tunnel` in each step and command, during setup and later. Make that substitution for the new install only, and leave an existing `mcp-tunnel` install alone.